The `workflows` setting on a Claude Managed Agents (beta) agent of type `multiagent_20261001` governs dynamic workflows, the agent's ability to start workflow runs for work with many pieces. Leaving it out at creation gives an agent with workflows enabled, because enabled is the default. The recommended practice is still to write `workflows` out in the agent configuration, even when the enabled state is exactly what the developer wants.